**Who runs the tool, and who reports back**

Tomás operates Claude Managed Agents (beta) for a game studio, using a `self_hosted` environment. His code executes one of the agent's toolset tools, and he needs to hand the output back. A teammate whose sessions use a different kind of environment asks whether she should copy his approach.

Tomás needs the user tool result event, `BetaManagedAgentsUserToolResultEvent`. The client sends it to provide the result of an agent-toolset tool execution. It is valid only on `self_hosted` environments, because there the sandbox-routed tools are executed by the client rather than the server.

His teammate should not send it, since her environment is not `self_hosted`. It is also a different event from `user.custom_tool_result`, which a client sends to provide the result of a custom tool execution.